**The `isinstance(tool_result["content"], list)` check in the Claude Cookbook zoom tool**

`isinstance(tool_result["content"], list)` is the guard that the Claude Cookbook zoom-tool notebook applies before displaying images from the Anthropic Python SDK's beta tool runner. An errored tool call carries a plain string as its `content` instead of a list of blocks, and only successful zooms have images to show.

```python
peek = cast(Any, runner.generate_tool_call_response())
for tool_result in peek["content"] if peek else []:
    if isinstance(tool_result["content"], list):
        show_tool_result(tool_result["content"], show_text=False)
```

`show_tool_result()` is a notebook helper that prints the text blocks and displays the image blocks of a tool result; `show_text=False` suppresses the text.